**Is `key_name` just the short name I gave the key?**

*Registering our Cloud KMS key for EFS from Python. I was about to pass only the key's name.*

It takes the full path, including project, location and key ring. For Enterprise Frontier Safeguards (EFS, in beta) on Google Cloud, the Python SDK call looks like this, run with an admin access token from the `ant` CLI:

```python
client = anthropic.Anthropic()

external_key = client.organization.external_keys.create(
    display_name="efs-google-cloud-eu",
    provider_config={
        "type": "gcp",
        "key_name": "projects/KEY_PROJECT_ID/locations/LOCATION/keyRings/KEY_RING/cryptoKeys/KEY",
    },
)

print(external_key.id)
```

Grant the EFS key service access to the key before you register it. Keep the printed ID, which starts with `ekey_`: it goes in the `external_key_ids` map when you save your settings with the data controls API.